**Our platform lead wants proof that hooking up a new plugin repo won't break anything. Is there a preview that leaves no trace in our Claude Enterprise org?**

Yes. The Plugins API, available to Claude Enterprise organizations, has two endpoints that report what a synchronization of a Git marketplace would do before you connect it:

- `POST /v1/organizations/plugin_marketplaces/validate_repository` reads a public GitHub repository.
- `POST /v1/organizations/plugin_marketplaces/validate_archive` reads a `.zip` of the marketplace directory that you upload.

Both are dry runs. No marketplace gets connected, nothing is stored, and the Activity Feed records no entry for the call. The report tells your lead whether `marketplace.json` is well-formed, which plugins would be skipped and why, and which plugins have warnings. Call either endpoint with an Enterprise Admin API key that holds `read:plugins` or `write:plugins`.